"Does this cost anything if we only switch it on to look around?" The question comes from the budget owner at a nonprofit that matches volunteers to food banks, where agents run on self-hosted Claude Managed Agents and a developer has proposed automated session review.

The answer is yes. Risk detection, the feature that reviews selected agents, works by sending the content of recent sessions to the organization's inference provider, and those calls are billed to the organization. There is no gap between finishing setup and the first check: it starts immediately when the administrator clicks **Turn on for all agents** in the console. The developer should therefore get the spending approved and uncheck any agents to leave out before that click. Anthropic's risk detection pricing information covers what checks cost.